**Q: I'm writing an MCP client, and a tool's `region` parameter gets copied into a header. When the argument is null, do I send an empty header, the word "null", or what?**

Send no header at all. In MCP SEP-2243 (created 2026-02-04), a tool parameter marked with `x-mcp-header` is mirrored into a custom HTTP header on the Streamable HTTP transport, so `"x-mcp-header": "Region"` produces `Mcp-Param-Region`. The client MUST omit that header in two situations: when the argument is null, as in `"region": null`, and when the parameter does not appear in the arguments. An empty string is a different case: the value `""` is sent as a header with an empty value.